After rating his session, a game developer using Claude Code sees a second question: "Can Anthropic look at your session transcript to help us improve Claude Code?" He has seen it before, never wants to share, and would like it to stop coming back.

That question is an optional follow-up, distinct from the "How is Claude doing this session?" rating that precedes it. It offers three answers:

- **Yes** shares the session transcript.
- **No** declines and sends nothing.
- **Don't ask again** declines and also stops the follow-up from appearing in future sessions.

**Don't ask again** is the one that fits him, since No declines without stopping future prompts. In every case, Claude Code uploads nothing unless he explicitly selects Yes, so having given a rating did not share his conversation.